Claude Platform on AWS has a dedicated setup page for customer-managed encryption keys (CMEK), the feature that lets Anthropic encrypt certain data at rest with a key the customer holds. The key service is AWS KMS, yet the general AWS KMS page, written for Claude Platform and Claude Enterprise, is a different page. The dedicated one is for organizations whose Claude Console sidebar shows **Account managed by AWS**.